**Letting users verify where an answer came from**

People who read an answer from an LLM-powered application often want to check it against the document it was drawn from. A support chatbot that answers from help center articles is one example: the user benefits from seeing which article and which sentence back up the reply. The Claude API covers this need with its citations feature. When Claude answers a question about documents that have citations enabled, it points to the supporting material in detail, so readers can trace each cited claim and confirm it themselves.